`modernize-uplift` is the build command in Anthropic's code-modernization plugin for Claude Code that moves a codebase to a newer version of the same technology, for example .NET Framework to .NET 8, Java 8 to 17, or Spring Boot 2 to 3. It keeps the existing code and fixes only what the new version breaks, working from a catalog of the breaking changes that this code actually hits. One pilot unit comes first, with its lessons written down, and batches follow. Its proof is the same test suite run on both versions.

```
modernize-uplift <name> [source-version] [target-version]
```